**Q: I want to hook Claude Code up to an external tool. One MCP server is for the whole team and another is just for me. Do both go in `.mcp.json`?**

Only the team's server does. `.mcp.json` configures Model Context Protocol (MCP) servers, which connect Claude to external tools such as databases and APIs. It is a project-only file at the repository root, and you commit it so that everyone working on the project shares the same servers.

Your personal server goes in `~/.claude.json`. That file is global-only and isn't committed, so the server stays with you rather than landing in the repository.